**Comparing box accuracy across two Claude models**

*I'm scoring two Claude models against hand-labelled boxes on 1075×1520 scans. One matches nicely, the other looks shrunken toward the top-left. Is the second just worse?*

Check the models' resolution tiers before you conclude that. Claude reports pixel positions in the image it processes, and the tier sets how much resizing happens first. Your scan costs 2,145 visual tokens (28×28 pixel patches). A high-resolution-tier model allows 4,784 tokens, leaves the scan unchanged, and returns coordinates that map directly onto the original. A standard-tier model allows 1,568, resizes the scan to 924×1307, and answers in that smaller space. Rescale the standard-tier boxes from 924×1307 to 1075×1520 before scoring, so that both sets share your labels' coordinate space.